To keep a study plan matched to where a law student actually is, only the opening two weeks get a daily schedule; the rest is budgeted per week and detailed as sessions are completed. Nothing is written to disk until the student has seen a prose summary, not raw YAML, and answered: "Does this feel right? Too ambitious? Too light? Missing a subject?" Claude is instructed to revise accordingly and save afterward. This is the confirmation step of `/law-student:study-plan`, a skill in Anthropic's claude-for-legal repository.